**Forwarding app lifecycle events in an iOS Zoom Contact Center app**

An iOS app that integrates the Zoom Contact Center SDK should pass its app lifecycle callbacks along, including `appDidBecomeActive` and `appWillTerminate` among others. Their destination is `ZoomCCInterface`. This iOS-only item sits in the cleanup semantics step of the Contact Center 5-Minute Preflight Runbook, which ships with the partner-built Zoom plugin in Anthropic's knowledge-work-plugins GitHub repository.